**Annotated code: a Python client after a move to Hosted on Azure**

This script uses Anthropic's Python SDK with Claude in Microsoft Foundry and Microsoft Entra ID authentication. The team moved Claude Sonnet 5.5 from Hosted on Anthropic to Hosted on Azure, the hosting option recommended for most workloads. It first confirmed that the script uses no feature unsupported there, such as code execution or Agent Skills.

```python
from anthropic import AnthropicFoundry
from azure.identity import DefaultAzureCredential, get_bearer_token_provider

token_provider = get_bearer_token_provider(
    DefaultAzureCredential(), "https://ai.azure.com/.default"
)

client = AnthropicFoundry(
    resource="example-resource",
    azure_ad_token_provider=token_provider,
)

message = client.messages.create(
    model="sonnet-on-azure",
    max_tokens=1024,
    messages=[{"role": "user", "content": "Hello!"}],
)
print(message.content)
```

**`model="sonnet-on-azure"`** is the custom name of the new deployment. A hosting change starts by deploying the model's other hosting version, either in the existing Foundry resource or in a new one. This team used its existing resource. The application then passes the new deployment name in `model`, and the old deployment is deleted once traffic has left it.

**If the call fails with `Invalid model parameter`,** this line is the first suspect. The value has to be a deployment name. Open the Foundry portal and verify that `sonnet-on-azure` exists and is configured correctly. The equivalent field in C# and Go is `Model`.

**`azure_ad_token_provider`** supplies the Entra ID access token. When a request authenticated with Entra ID returns `401 Unauthorized`, check that the token is valid and has not expired. Expiry typically comes after 1 hour.